**Planning worksheet: changing the platform or the model under Claude's memory tool**

An application already uses the memory tool, the client-side feature through which Claude reads and writes persistent files in `/memories`, on the Claude API. Two changes are proposed. Each is tested against two questions: is the tool still available, and is anything about zero data retention (ZDR) affected?

**Change A: move from the Claude API to Microsoft Foundry.**

Availability holds. Microsoft Foundry supports the memory tool through the Messages API for all models, which matches the first-party Claude API exactly. The result would be the same for the other five destinations, because one support row (Messages API, Available, all models) covers all seven platforms:

- Claude API
- Amazon Bedrock
- Amazon Bedrock (bedrock-runtime)
- Claude Platform on AWS
- Claude Models on Google Cloud (Anthropic managed)
- Claude Models on Google Cloud (Google managed)
- Microsoft Foundry

The ZDR exception listed for the memory tool is stated in terms of models, which leads to the second change.

**Change B: swap one Claude model for another, for example `claude-sonnet-5` for `claude-opus-5-6`.**

Availability holds here too, since the Messages API offers the memory tool for all models and no model choice takes it away. The ZDR question needs a closer look. The memory tool is ZDR eligible, so developers who need zero data retention are able to adopt it, but restrictions apply to Covered Models. A developer who depends on ZDR should find out whether the new model belongs to the Covered Models before approving the swap.